**How do I rebuild a tool call's arguments from raw Claude stream events?** *Plain Python, no SDK. I have each event's data as a dict already.*

Join the strings, then parse once. A streamed `tool_use` block receives its `input` field through `input_json_delta` deltas. Each `partial_json` value is a partial JSON string such as `"{\"location\": \"San Fra"`, a format chosen for maximum granularity.

```python
import json

parts = {}
for event in events:
    if event["type"] == "content_block_delta" and event["delta"]["type"] == "input_json_delta":
        parts.setdefault(event["index"], []).append(event["delta"]["partial_json"])
    elif event["type"] == "content_block_stop" and event["index"] in parts:
        tool_input = json.loads("".join(parts[event["index"]]))
```

The final `tool_use.input` is always an object, even though the fragments are strings. Receiving `content_block_stop` tells you that you can parse; run the tool only when the stop reason is `tool_use`. With Resumable Messages (beta), don't parse a block whose stop event has `incomplete: true`.